**Setting how long claude.ai chats, files, and projects are kept**

An organization that wants to set the retention of its claude.ai chats, files, and projects does so by opening **Organization settings** in claude.ai and going to the **Data and privacy** page. Content can still disappear earlier than the policy says, because a user may delete it first. Those two things, the organization's policy and earlier user deletion, govern the claude.ai content accessible through Anthropic's Compliance API.